**When a subagent's MCP server connects and disconnects**

If an MCP server comes up as a Claude Code subagent starts and goes away after the final agent relying on it is done, that server was defined inline in the subagent's `mcpServers` field. That startup connection is subject to the trust rule covering the folder that holds the agent file. If the subagent instead uses the connection its parent session already has, the `mcpServers` entry is a string reference, such as `- github`.